Reviewing a pull request for a marina's berth-reservation agent, an engineer spots `0.0.0.0/0` in the proxy's `upstream.allowed_ips`. The author explains that it made an address-validation error disappear and would like to ship it.

The engineer should decline. In an MCP tunnel on Claude Platform, a research preview feature, the proxy's address check is its defense against SSRF (server-side request forgery). An entry of `0.0.0.0/0` disables that protection entirely, so it should be avoided outside of local testing.

The proper change begins with the address in the log line `IP validation failed: <ip> is not a private address`. If that address is legitimate, the author adds the narrowest CIDR block covering it. The list also needs the private ranges that the marina's other upstream MCP servers use, because `allowed_ips` replaces the RFC1918 default.